**Gateway on, self-hosted Claude Managed Agents. The agent's download from a new host fails with 403. Why?**

Check whether that host is on your allowed list. The egress gateway, the proxy that sandboxes must go through to reach the internet, answers with a `403` error when a request targets a host that you haven't listed.

The list is the server's `egress.allowed_hostnames` setting, or `CMA_EGRESS__ALLOWED_HOSTNAMES` in `.env` for the Compose stack. Entries are exact public hostnames without wildcards, and they should cover every host that your agents' commands download from. After adding one, apply the change: `docker compose up -d` on Docker Compose, or the procedure for applying a settings file change on Kubernetes.